**Q: MCP server needs an LLM call. Sampling's deprecated. Replacement?**

Call an LLM provider's API directly from the server. Sampling (`sampling/createMessage`) is the Model Context Protocol (MCP) feature through which a server asks the client for an LLM completion. SEP-2577, the proposal created on 2026-04-14 that deprecated it, says that servers needing LLM capabilities can integrate directly with LLM provider APIs. That approach gives the server full control over model selection, parameters and streaming. It also avoids depending on client support for Sampling, which SEP-2577 reports few clients offer. An existing server that uses Sampling keeps working during the deprecation period, but you should plan for the feature's eventual removal.